**Q: I tried a tool name as the matcher on an `Elicitation` hook in Claude Code, since that works for `PreToolUse`. Shouldn't it be the same?**

No, each event type matches on its own field. `PreToolUse` filters on tool name, but `Elicitation` filters on the MCP server name. Use the names of the MCP servers you have configured. `ElicitationResult` works the same way and takes the same values, so a server named `github` would be matched as `"matcher": "github"` on either event.

`UserPromptExpansion` is another event where tool names don't apply. Its matcher filters on command name, and the values are the names of your own skills or commands. Check which field an event uses before copying a matcher from one hook to another.